**My agent juggles files and sub-agents over a long job. Who keeps track of all that?**

*I've been storing the transcript in my own database and I'm tired of it.*

You've been doing that because the Messages API leaves conversation history to the developer. Claude Managed Agents handles state differently: its sessions keep both the history and the files for you.

Claude Managed Agents is a prebuilt agent harness running on managed infrastructure, and complex, long-running agents are what it is best for. Anthropic runs the tool loop there, along with multiagent orchestration, which is the coordination of several agents. Two jobs you currently own, driving tool calls and holding state, would therefore move off your side.